A platform engineer named Tunde has drafted a ticket template so that each team can request "Claude access" for a repository on the company's self-hosted GitHub. He expects to configure every project separately before anyone can hand Claude a task in the cloud.

With Claude Code's GitHub Enterprise Server (GHES) support, available on Team and Enterprise plans, the connection is made once for the whole instance, by an Owner of the Claude organization. During that setup the Owner installs a GitHub App on the chosen repositories or organizations and enables Code Review. Developers can then run cloud sessions and get automated code reviews without any per-repository configuration.

A developer starts a cloud session in either of two ways: in the browser at claude.ai/code, or from the terminal:

```bash
claude --cloud
```